# Pairing session: trimming a log-triage coordinator

Priya and Tomás were tuning a Claude Managed Agents (beta) coordinator of the `multiagent_20261001` type. It splits a handful of log files among the subagents on its roster, its list of predefined workers.

**Tomás:** The subagents ignore the time window that the user gave. They are all in one session, so why?

**Priya:** Each one runs in its own thread. Threads have the filesystem in common, but history and tools are not shared. The coordinator needs to put the window in the delegated message or write it to disk.

**Tomás:** Next problem. I don't want the coordinator delegating to agents it defines itself, so I planned to set `subagents: {"type": "disabled"}`.

**Priya:** That removes your roster too. Set `subagents.inline_agents` to `{"type": "disabled"}`, and the rostered workers remain. If dynamic workflows were staying on, you would do the same under `workflows` and list the workers in `workflows.predefined_agents`.

**Tomás:** Are they staying on? Finance asked us to hold this agent's cost down.

**Priya:** Then they go off. A workflow run is meant for work with many pieces, such as hundreds of documents, and every agent in a run spends tokens. Runs should be reserved for tasks that call for them, and simple agents should go without. This is the setting:

```json
"workflows": {"type": "disabled"}
```

**Tomás:** Do I have to resend that with each prompt edit?

**Priya:** No. An update that omits `workflows` preserves the disabled state. Watch for `workflows: null`, though, because an update that sends it turns workflows on again.